**Two reasons to bill with customers' tokens**

Some Linked billing apps (Claude Platform, beta) bill using each customer's own access token. One reason is that the code calling Claude for the customer is not fully under your control; a sandboxed agent is an example. Another is a preference that all billed requests carry the customer's token. Either reason means you want refresh tokens, so switch on **Offline access**. An app that bills solely with its operator service account's credential keeps **Offline access** switched off.